Claude Tag, which lets teams work with Claude in workspace channels, can keep an output current. Any of its reply forms, such as a message, a file or chart, or an interactive page, can be updated in place over time so that it stays up to date without anyone asking. This suits a digest, an index or a standing report.